**A ready-made repository skill to try**

Anyone who wants to see a complete skill, with instructions, a reference file and a runnable script, can get one from a single public repository. Mount `https://github.com/anthropics/claude-cookbooks` in a Claude Managed Agents session (beta `managed-agents-2026-04-01`) on an Anthropic-hosted `anthropic_cloud` environment; self-hosted sandboxes don't clone GitHub repositories. The reference file, `style_guide.md`, holds a scoring rubric, while `validate_notebook.py` is the script. Both belong to the skill called `cookbook-audit`.